**Bedrock prefixes for Claude Opus 5.6, Sonnet 5.6 and similar models**

Claude Opus 5.6 (`anthropic.claude-opus-5-6`) takes only two inference profile prefixes on Amazon Bedrock, `global` and `us`. The prefix is the part placed before the base model ID that sets where AWS routes a request. Four more models have the same pair:

- Claude Sonnet 5.6: `anthropic.claude-sonnet-5-6`
- Claude Fable 5.1: `anthropic.claude-fable-5-1`
- Claude Mythos 5.1: `anthropic.claude-mythos-5-1`
- Claude Fable 5: `anthropic.claude-fable-5`

The deprecated Claude Opus 4.1 (`anthropic.claude-opus-4-1-20250805-v1:0`) is narrower and takes `us` alone.